A grant writer named Beatriz saved the helper that Claude built for her ten minutes ago. A real deadline is coming, and she hasn't seen what is inside it.

She made a plugin, a package of skills, commands, and connectors, using **Create with Claude** in claude.ai or the Claude desktop app. Such a plugin should be reviewed before anyone relies on it. Beatriz takes these steps:

1. Go to the your plugins page at claude.ai/customize/plugins/yours and select the new plugin.
2. Read the skills, commands, and connectors it contains.
3. Sign in to any bundled connector from the plugin's page.

After that, she tries the plugin on a real request of the kind it was made for.